Claude Opus 5.6 is built for long-running agentic coding and knowledge work, and Anthropic recommends it as the starting model for most workloads when a developer is unsure which model to use. Claude Fable 5.2 is the model for demanding reasoning and long-horizon agentic work. It is also the next step when a team's evals on Claude Opus 5.6, run at a higher setting of the effort parameter, still fall short.